**Replacing the CA that MCP tunnel setup created**

Replacing the certificate authority (CA) that setup created is required right away in one case of a domain or ID correction on a Claude Enterprise MCP tunnel with a setup-issued server certificate. The case is that an Owner finds this install's CA fingerprint revoked under **Certificates** on the correct tunnel's page. Record the old fingerprint too. You use it later to compare CA fingerprints with the wrong tunnel's installs and to revoke credentials on the wrong tunnel.